**I'm already on Claude Haiku 5.5. Is there anything left to tune for speed?**

*I figured that once I'd picked the quickest model, there was no request setting that could make it faster or cheaper.*

There is one: effort. On Claude Haiku 5.5, effort is the main control for speed and cost, and `low` is the cheapest and fastest level. In a Messages API request it goes inside `output_config`, as in this Python SDK call:

```python
import anthropic

client = anthropic.Anthropic()

message = client.messages.create(
    model="claude-haiku-5-5",
    max_tokens=1024,
    output_config={"effort": "low"},
    messages=[
        {"role": "user", "content": "Suggest a title for a post about bread baking."}
    ],
)
```

Even at `low`, leave room in `max_tokens`, the hard cap on generated length, for the model's thinking. This request allows 1024 tokens for a short answer.